A repository newly added to Claude Code Review from the **Add a repository** dialog gets its review timing in one of two ways. When its GitHub organization is covered as a whole, it inherits whatever **Review runs** option the organization's row holds. In every other case it begins by reviewing on pushes to the pull request branch, the option named **After every push**.